**Where should agent definitions live: application code or config files?**

We're a small team putting Claude Managed Agents into a .NET backend. Before we settle on a pattern, I'd like to know whether agents and environments belong in our C# code or somewhere else.

**Answer:** The recommended approach for Managed Agents (beta) is files. Define your agents and environments as version-controlled files and sync them to the platform with the `ant apply` command. Agents are persistent, so they get created once and are used by ID afterwards.

Creating them from C# is possible through `client.Beta.Agents.Create` and `client.Beta.Environments.Create`. If you must go that way, run those calls in a setup step and store the IDs they return. Your application then passes the stored IDs to `client.Beta.Sessions.Create` whenever it starts a session.